**`sandboxwarmpools` are deleted ahead of the chart upgrade**

`sandboxwarmpools` is one of the four Agent Sandbox resource types, and its objects are the first thing removed when a self-hosted Claude Managed Agents environment on GKE switches to `v1beta1`. The sandbox chart's upgrade comes second. Run both from the top directory of the server's release archive:

```bash
kubectl -n cma delete sandboxwarmpools --all
helm upgrade cma kubernetes/chart --namespace cma -f cma-values.yaml --wait
```

Replace the namespace, Helm release and values files with the environment's own, and include its `--set` options.